**`ephemeral_5m_input_tokens` and `ephemeral_1h_input_tokens`**

These two fields sit inside `usage.cache_creation` in a Claude API response. Together they divide `cache_creation_input_tokens`, the tokens written to the prompt cache by that request, according to TTL, the lifetime of the cache entry: five minutes for the first field, one hour for the second. The split is useful when a write appears that you cannot account for. Server tools such as web search, for instance, add a 5-minute write after tool results when the request already uses caching.